Two questions settle how a company that uses Claude approaches Anthropic about zero data retention or Enterprise Frontier Safeguards, a beta program. Did a software vendor whose product it uses Claude in ask it to apply? If not, the standard "Apply for Enterprise Frontier Safeguards" route is the one to take. Has Anthropic already approved it? If so, linking the organization and finishing setup are enough, and the application is skipped. A company that was asked and isn't yet approved completes the application from the vendor's link.